**Q: Does setting US inference on Claude Platform on AWS cost extra, or is it the same rate as the default?**

It costs more on Claude 4.6 and later models. The `inference_geo` parameter sets the geography where inference runs, and on Claude Platform on AWS, `inference_geo: "us"` applies a 1.1x pricing multiplier. The default value, `inference_geo: "global"`, is charged at standard pricing.

Take Claude Opus 4.6, with standard prices of $5 per million base input tokens and $25 per million output tokens. With `inference_geo: "us"`, those work out to $5.50 and $27.50. Leaving the parameter at its global default keeps the $5 and $25 rates.